**Having Claude build a presentation while you keep talking**

Asking out loud for a set of slides and continuing the conversation as Claude produces them is possible for subscribers on Pro, Max, Ultra, or Team. People on the Free or Enterprise plan can hold spoken conversations with Claude but cannot hand off work this way, and Claude for Apple Watch doesn't support it either. The capability is giving Claude tasks in voice mode, the speech feature of the Claude apps.